**`CreateTaskResult`: when an MCP server may return it**

`CreateTaskResult` is the result that carries a task handle in the Model Context Protocol Tasks extension. Under SEP-2663 (created 2026-04-27), a server that has negotiated the extension MAY return it in place of a standard result such as `CallToolResult`, for any supported request, at its own discretion and request by request. The server is the sole decider. Clients do not signal a task preference on the request, and declaring the extension capability does not mean a client requires `CreateTaskResult`. SEP-2663 is a historical record; the current specification is authoritative.